`authentication.identity_token` is the part of a Workload Identity Federation profile that tells the Anthropic SDK where to get the JWT issued by the identity provider. A profile (a named configuration file) may omit it. In that case the SDK falls back to the environment and uses `ANTHROPIC_IDENTITY_TOKEN_FILE`, a path to the JWT, or `ANTHROPIC_IDENTITY_TOKEN`, the literal JWT string.